A grant-writing platform drafts long proposals with a beta option that spreads one reply over several requests. One draft ends abruptly, though it hit no token limit and no error was raised. The developer wonders whether to restart it or pick up where it stopped.

The option is Resumable Messages on the Claude Messages API, and the value to check for is `stop_reason: "server_timeout"`, also in beta. It means that the API ended a request with Resumable Messages enabled at or before its server timeout.

Two steps follow. First, treat the response as truncated, so the partial proposal is not presented as finished. Second, inspect `stop_details.resumption`. If it has the type `available`, resume the turn using the Resumable Messages procedure. Resuming depends on that type, so the platform's handler should test for `available` before it tries rather than assume that every timed-out draft can be continued.